Dental-lab technicians check material usage through a C# console utility, and they want readable sentences appearing as Claude writes them rather than a dump of raw event objects. The utility builds its `runner` with `client.Beta.Messages.ToolRunner(...)`, the beta tool runner in the Claude C# SDK that executes tools on Claude's request.

`runner.Streaming()` returns a nested async sequence with one inner stream for each API call. Two checks then narrow the events down to text:

```csharp
await foreach (var stream in runner.Streaming())
{
    await foreach (var streamEvent in stream)
    {
        if (streamEvent.TryPickContentBlockDelta(out var deltaEvent)
            && deltaEvent.Delta.TryPickText(out var textDelta))
        {
            Console.Write(textDelta.Text);
        }
    }
    Console.WriteLine();
}
```

`TryPickContentBlockDelta` selects events that carry an increment of content, and `TryPickText` selects the increments that are text. Anything failing either check is not printed. The `WriteLine` call ends the line after each API call.